**Q: Our activity feed shows `artifact_type_design_enabled` going to false. So the Claude Design setting got switched off for the organization?**

That entry doesn't tell you so. `artifact_type_design_enabled` tracks the organization setting that lets members create Design, one of Anthropic's built-in Artifact types, and that setting is separate from the Claude Design setting despite the similar name.

In the Claude Compliance API, the entry sits in the `updates` array of a `ClaudeOrganizationSettingsUpdated` activity from `GET /v1/compliance/activities`:

```json
{
  "type": "artifact_type_design_enabled",
  "current_value": false,
  "previous_value": true
}
```

Report this as a change to the Design Artifact type only. A third similar name exists too: Design systems is another built-in Artifact type, recorded as `artifact_type_design_systems_enabled`.